A brewery's tasting-note generator runs on Claude Platform on AWS. Its developer has six cost-cutting ideas from a friend who calls Anthropic's first-party (1P) API, and she is about to estimate savings for all six.

Availability gets checked before any sizing. What the first-party Claude API supports cannot be assumed to carry over to Bedrock, Vertex, Foundry, Claude Platform on AWS, or Claude Models on Google Cloud (Anthropic managed). Per-platform feature availability also changes across releases, so she looks up the current status of each idea for her platform instead of relying on memory. A lever that cannot ship there is not worth ranking. It stays in her report under "skipped", together with the availability reason, so readers can see why it was left out. Only the supported levers go on to receive a savings ceiling and a place in the ranked shortlist.